**Q: The tool is called `str_replace_based_edit_tool`, so I take it replacing strings is all it does and I have to register more tools for reading and creating files?**

The name undersells it. That single tool name covers all four commands of Claude's text editor tool: `view`, `str_replace`, `create` and `insert`. You list it once in your Messages API request, and every call comes back as a `tool_use` block with the same `name`.

To learn which operation Claude wants, look at `command` inside `input`. Every command also includes a `path`.

```json
{
  "type": "tool_use",
  "id": "toolu_02B19r91rw91mr917835mr9",
  "name": "str_replace_based_edit_tool",
  "input": {"command": "view", "path": "src/"}
}
```

Here the name mentions replacement, yet the request is a directory listing. Route your handler on `input.command`.